A vineyard's two-person IT team is listing the recurring jobs for the host that connects Claude to its harvest-planning server, and nobody has written anything down about certificates.

A Claude Enterprise MCP tunnel on Docker Compose gives its proxy a server certificate that lasts 90 days. If the install used the **Setup token** option or the **Your own CA** option (CA means certificate authority), it needs this renewal command scheduled every day:

```bash
cd /path/to/mcp-tunnel && docker compose run --rm -T setup renew-cert --output=dir:/data --renew-before=720h
```

Substitute the deployment directory's path and test the command once. Then schedule it, with cron for example, under a user who has access to Docker, and raise an alert whenever it fails.

The single exception is an install that uses **Your own server certificate**. It runs no renewal job, and its operators renew the certificate themselves before expiry.